**Q: I've got my payload object ready for a Zoom video session token, but how do I actually sign it, and what should my endpoint send back to the frontend?**

The partner-built Zoom plugin for Claude shows one way in its example endpoint, `api/zoom-token/route.ts`, written for the Zoom Video SDK UI Toolkit. It imports `KJUR` from the `jsrsasign` library and signs the JWT with the HS256 algorithm by calling `KJUR.jws.JWS.sign`. The signing key is `process.env.ZOOM_VIDEO_SDK_SECRET`, the Video SDK Secret, which must never be exposed and stays on the server. The response is JSON with the token under the key `signature`.

```typescript
import { KJUR } from 'jsrsasign';

const token = KJUR.jws.JWS.sign(
  'HS256',
  JSON.stringify({ alg: 'HS256', typ: 'JWT' }),
  JSON.stringify(payload),
  process.env.ZOOM_VIDEO_SDK_SECRET
);

return Response.json({ signature: token });
```